**Per-geography MDM configuration profiles**

MDM configuration profiles deliver settings to Claude Desktop on third-party (3P) through device management tools such as Jamf or Intune. A multi-region organization that uses Google Cloud's Agent Platform or Amazon Bedrock for inference should deploy a distinct profile for each geography, so that every group of users sends inference requests to an endpoint in its own region. Each of the two providers offers Claude models in the EU, UK, and Asia/Pacific regions. Consult the provider's model-availability documentation for the current list.